**Is a credentials object required on EKS?**

Not always. Python code in an EKS pod can authenticate to the Claude API through Workload Identity Federation with a bare constructor:

```python
import anthropic

client = anthropic.Anthropic()
```

This works on the condition that the Pod spec supplies the federation settings, which the SDK then picks up without being told. Those settings are the projected token's path and four IDs, set as `ANTHROPIC_IDENTITY_TOKEN_FILE`, `ANTHROPIC_FEDERATION_RULE_ID`, `ANTHROPIC_ORGANIZATION_ID`, `ANTHROPIC_SERVICE_ACCOUNT_ID` and `ANTHROPIC_WORKSPACE_ID`.